# Precedence in Claude Tag: how overlapping access resolves

Claude Tag assigns Claude's access in Slack through bundles, which carry items such as credentials, repositories, and plugins. A bundle applies at one of three scopes: **Slack** (every connected workspace and channel), one workspace, or one channel.

## Access accumulates

A channel receives the union of all bundles that apply to it, to its workspace, and to **Slack**. A narrower scope adds to the wider ones and doesn't replace them. Repository grants and plugins combine the same way, so each repository and plugin from any bundle in the channel's chain is available there.

## Credentials for one host

Two bundles may each carry a credential for the same host. Claude then uses the one from the narrowest scope, ranking channel first, workspace second, and **Slack** last. The ranking considers only credentials that cover the request. If the channel's credential is restricted to certain paths or HTTP methods, other requests to that host use the next credential in the order that covers them.

## Blocks and allows for one domain

Agent Proxy blocks or forwards the requests it receives according to where a domain is blocked and where it is allowed. It blocks the requests that a block covers in three cases:

- A domain entry or connector allows the domain at the same scope as the block.
- The block is at a narrower scope than the allow.
- Only the environment's network access setting allows the domain.

The allow prevails when it is the narrower of the two. With a block on **Slack** and a channel-level domain entry or connector, Agent Proxy forwards what the channel allows. An organization-wide block therefore holds only if no workspace or channel allows the domain, whether by name, by a `*` domain entry, or by a connector whose allowed websites include it.